The IT team at a news publisher keeps a hand-edited spreadsheet of the wire-service and archive servers configured for Claude in Slack. It drifts out of date whenever an admin forgets to update it.

The Claude Tag Activity Feed can feed that sheet, because a change records these events whether it's made in claude.ai or with the Claude Tag API (beta, Claude Enterprise organizations only), while the Compliance API is on. When a domain entry is added, the feed records `ccr_agent_proxy_rule_created`; when it changes, `ccr_agent_proxy_rule_updated`. In both events, the `hosts` field holds the entry's hosts after the change. A script can copy `hosts` into the row for that event's `rule_id`. It should check `hosts_truncated` too, which is `true` when a long list was cut. If the organization uses a customer-managed encryption key or couldn't be checked for one, `hosts` is empty.